**`ZoomMtg.getCurrentUser` and `ZoomMtg.getAttendeeslist` (Zoom Meeting SDK Web, Client View)**

`ZoomMtg.getCurrentUser()` and `ZoomMtg.getAttendeeslist()` are among the common Client View methods listed by the zoom-meeting-sdk-web skill, which belongs to the partner-built Zoom plugin in Anthropic's knowledge-work-plugins repository. Client View is the full-page integration of the Zoom Meeting SDK for Web, and its methods live on the `ZoomMtg` object. `getCurrentUser` delivers its answer to a `success` callback, where the user is found at `res.result.currentUser`. `getAttendeeslist`, called with an empty object, gets all attendees.

```javascript
ZoomMtg.getCurrentUser({
  success: (res) => console.log(res.result.currentUser)
});

ZoomMtg.getAttendeeslist({});
```